**`claude-haiku-4-5`: what does it resolve to, and is it covered by the "model stays constant" promise?**

It is a convenience alias, a shorter name that the Claude API accepts for a Claude 4.5 model. An alias of this kind points to the most recent dated snapshot for its minor version, so `claude-haiku-4-5` stays within Claude Haiku 4.5 and picks the latest dated snapshot there.

The promise doesn't extend to it. Anthropic guarantees that the underlying model remains constant for the lifetime of a model ID, and aliases are excluded. To be covered, send the dated ID, `claude-haiku-4-5-20251001`.

Newer names can look similar without being aliases. `claude-sonnet-4-6`, from the 4.6 generation, is the snapshot itself and does carry the guarantee.